A help desk lead at a publishing house keeps answering tickets from staff who are unsure which organization to use when they sign in to Claude Console. Her fix so far is a reminder note on the intranet, and she would prefer a setting in the app.

The managed-configuration key to look at in Claude Desktop on 3P (third-party) is `enforceConsoleSignInOrgList`. The app shows it as "Enforce Required organization for Claude Console sign-in", and it belongs to the Connection category. It carries no Admin Console badge, the mark for keys that also work with Admin Console deployments. She therefore plans on the standard routes for Claude Desktop on 3P keys: unless a key is labeled otherwise, it can be set in an MDM profile or the local configuration file, or returned from a bootstrap server.